After switching to Claude Opus 4.7, an application that sends screenshots or document pages may see its image token counts rise without any opt-in, by as much as about 3x compared with prior models. Behind the increase is a larger resolution ceiling: the long-edge limit went from 1,568 to 2,576 pixels on April 16, 2026, to help with computer use, reading screenshots, and analyzing documents. That automatic, header-free capability is high-resolution image input.